An insurance-training company is planning its course generator on Amazon Bedrock. The design sketch lists the Converse API for live lessons, a batch inference job for bulk quizzes, and message threads, and the team wants cut-off output to be continuable throughout.

Resumable Messages (beta, header `resumption-2026-10-08`, not available in AWS GovCloud) continues a stopped turn with a resumption token, and each item needs checking against it:

- **Live lessons:** on `bedrock-runtime`, the feature works through the InvokeModel API, streaming or not, and not through Converse.
- **Bulk quizzes:** on `bedrock-mantle` and `bedrock-runtime` alike, a request in a batch inference job gets no resumption token and can't send one.
- **Message threads:** these are unavailable on both, whether or not Resumable Messages is enabled.

The team switches live lessons to InvokeModel, runs any quiz that must be resumable outside batch inference, and drops threads from the design.